**Swapping the server API key on Kubernetes without touching the encryption key**

Replacing the server API key of self-hosted Claude Managed Agents on Kubernetes is a one-value edit, because the encryption key lives in the same Secret and must stay as it is. The value is `CMA_SERVER__API_KEY`, and the Secret is `cma-server-keys` (or `cma-onprem-server` under the earlier object names). Restart by taking the server's Deployment down to zero replicas, waiting for the pods to disappear, and scaling up again. Clients then need the new key before you start them and your own workers.